A corporate secretary looks after a parent company and a dozen subsidiaries of different kinds, formed in different places. Her spreadsheet of filing dates is out of date, and she wants to know what is due and whether anything has slipped.

The Entity Compliance Tracker, an agent in the `corporate-legal` plugin of Anthropic's Claude for Legal, addresses both questions. It computes filing deadlines across jurisdictions and entity types, and it runs health audits. She starts it with:

```
/corporate-legal:entity-compliance
```

Because the deadline calculation covers both where an entity sits and what type it is, it suits a mixed group like hers. The computed dates and audit results are a draft for attorney review, so a lawyer verifies them before anyone relies on them.